**`upstream.tls.ca_file`: the bundle for private CAs**

`upstream.tls.ca_file` points the proxy of a Claude Enterprise MCP tunnel at a certificate authority (CA) bundle mounted in the proxy's container. It is the setting for an `https://` route whose private CA was not added to the proxy's image. The bundle must hold that CA, and CAs already in the bundle stay there. A different setting handles public CAs and CAs added to the image: `upstream.tls.include_system_cas`, set to `true`.